**Q: Which endpoints manage emergency addresses in Zoom Phone?**

There are five, according to the Zoom Phone API reference in the partner-built Zoom plugin for Claude (`partner-built/zoom-plugin/skills/rest-api/references/phone.md` in the anthropics/knowledge-work-plugins repository). Two work on the collection, and three work on a single address identified by `emergencyAddressId`:

```
GET    /phone/emergency_addresses                        listEmergencyAddresses
POST   /phone/emergency_addresses                        addEmergencyAddress
GET    /phone/emergency_addresses/{emergencyAddressId}   getEmergencyAddress
PATCH  /phone/emergency_addresses/{emergencyAddressId}   updateEmergencyAddress
DELETE /phone/emergency_addresses/{emergencyAddressId}   deleteEmergencyAddress
```

The collection path lists addresses and adds new ones, while the ID path gets details, updates and deletes. All paths are relative to the base URL `https://api.zoom.us/v2`. Scopes are defined per operation, so check the Zoom API Hub operation page for the exact scopes before implementing.